An investor uploads a 240-page annual report in PDF form to Claude and asks what the revenue chart shows. Claude can work with the surrounding paragraphs but not the chart, even though it read charts in a 30-page PDF the day before.

Page count explains the difference. In PDFs of 100 pages or fewer, Claude analyzes the text together with visual elements such as images, charts and graphics. From 101 to 1000 pages, it processes the text alone and leaves the visuals unanalyzed.

To get the chart read, he can divide the report into smaller PDFs of no more than 100 pages each and upload the part that contains it. The full file still works for questions about the text.